# Worked Example: A Cell Count in ASM

Suppose a cell counter reports a viable cell density of 2.5e6 cells/mL and a viability of 95.2%. The goal is to express these in the Allotrope Simple Model (ASM), the JSON-based standard that gives laboratory instrument data semantic consistency. The example follows the ASM schema overview in the instrument-data-to-allotrope skill, which ships in the bio-research plugin of Anthropic's knowledge-work-plugins repository.

**Pick the schema.** Cell counting uses `cell-counting/REC/2024/09/cell-counting.schema.json`. Its key fields are `viable-cell-density` in cells/mL, `viability` as a percentage, `total-cell-count`, `dead-cell-count` and `cell-diameter-distribution-datum`. The two readings match the first two fields.

**Write each reading as a value datum.** A value datum is a simple value paired with its unit, in the form `{"value": 95.2, "unit": "%"}`.

**Group them as an aggregate datum.** An aggregate datum is a collection of related values, listed in a `measurement-document` array inside a `measurement-aggregate-document`:

```json
{
  "measurement-aggregate-document": {
    "measurement-document": [
      { "viable-cell-density": {"value": 2.5e6, "unit": "(cell/mL)"} },
      { "viability": {"value": 95.2, "unit": "%"} }
    ]
  }
}
```

The density unit is written `(cell/mL)` in the JSON. The third ASM data pattern, the data cube, is for multi-dimensional array data and is not used for these two single values.

**Place the block in the file.** ASM data sits under a `<technique>-aggregate-document` key. That key contains a `device-system-document` and a `<technique>-document` array, and the block above has the shape of one entry in that array.